# Design note: hooks, mods, skills and plugins after Claude Code 2.1.348

**Scope.** This note is for authors who extend Claude Code. It records four changes from version 2.1.348 (December 15, 2026) and a design decision for each.

**Hooks.** The input of `UserPromptSubmit` hooks gained `attachments`. It holds the images and documents sent with the prompt, and each image comes with a file path.
*Decision:* a hook that needs to know what accompanied a prompt reads `attachments` and uses the file path to reach an image.

**Mods.** The `ui.offer` event was changed to fire at one more moment, before a prompt suggestion is generated, so that a mod can decline the suggestion.
*Decision:* a mod written only for toasts matches `place: "toast"`, so that it hears nothing else from the event.

**Skills and commands.** A `!` shell line that uses piped arguments, beyond one plain word, was changed to be left for Claude to run in `claude -p` and piped runs.
*Decision:* instructions for users say that arguments they trust go in the prompt, not through the pipe.

**Plugins.** For users signed in to Claude, OpenTelemetry cost, token and API request data began naming third-party plugins and their skills.
*Decision:* authors of third-party plugins assume that plugin and skill names can appear in that data. Users who want the names left out set `OTEL_LOG_TOOL_DETAILS=0`.